**Q: What if I haven't done the task in the chat with Claude? Can `build-agent` still work from a description?**

It can, though the `build-agent` skill in Anthropic's Small Business plugin considers this the weaker of its two starting points. When the owner hasn't walked through the task in the conversation, the skill tells Claude to ask them to describe concretely the last time they did it. Real specifics reveal more than an abstract summary. The skill's comparison is that "last Tuesday I pulled the carrier file, matched it against what we'd booked, and chased six discrepancies" tells Claude more than "I reconcile commissions." For how to get a complete picture without an interrogation, the skill points to its file `reference/capture.md`.